KYC Screener is a plugin listed on the Claude marketplace at claude.com/marketplace/plugins/kyc-screener. KYC stands for "know your customer", the checks a firm makes on a client it is taking on. The listing sums up the plugin's work in one line: "Parses onboarding docs, runs the rules engine, flags gaps". In other words, it reads the documents that arrive with an onboarding, puts the result through the rules engine, and points out what is missing.